**Claude Desktop on 3P user data backup: tool, size and coverage**

The user data backup for Claude Desktop on third-party (3P) on Windows, made before a package change, has three practical constraints. The copy tool must support paths longer than 260 characters, and the administrator checks afterward that it copied every file. Each backed-up folder can be 10 GB or more. A profile that the administrator can't reach, for example one in a container that isn't attached, is not in the backup.